Passing `group_type` to either list endpoint (organization or workspace) of Claude Platform's Rate Limits API narrows the response to one category of rate limit group. The parameter is optional and accepts `model_group`, `batch`, `web_search`, `token_count`, `files`, or `skills`. Three of those values, `token_count`, `files`, and `skills`, are valid yet always produce an empty `data` list. Neither endpoint returns the limits for the Token Counting API, the Files API, or the Skills API.